The Onfire connector for Claude, from the AI revenue-intelligence platform Onfire, includes eight tools for prospecting, research and enrichment. They are `ai_prospecting`, `ai_prospecting_field_glossary`, `account_research`, `contact_data_enrichment`, `deanonymize_emails`, `match_person`, `match_company` and `detect_warm_intros`. These sit among the connector's other tools, which cover company data, intent, community messages and datasets.